# The incident.io Plugin for Claude

The incident.io plugin is listed in the Claude plugin marketplace on claude.com. Its listing describes it as making an agent fluent in incident.io, and it covers three areas of work. The first is responding to incidents and investigating them. The second is working with on-call schedules and escalations. The third is authoring operational content, meaning the runbooks, skills, plugins and architecture docs that incident.io investigations draw on.

The official incident.io MCP server comes bundled with the plugin. It authenticates with OAuth the first time it is used.

Four uses are named in the listing, each illustrated with an example prompt:

1. **Respond to an incident.** The example opens an incident, pages the on-call and starts a timeline.
2. **Investigate what happened.** The example asks for the impact window, what was changed and what is still open.
3. **Check on-call and escalations.** The example asks who is on call and what the escalation path is if that person does not respond.
4. **Author response documentation.** The example drafts a runbook from how the last two incidents were handled.

The listing shows six skills among the plugin's contents: `architecture`, `architecture-author`, `catalog`, `doctor`, `extensions` and `incidents`. It also shows one hook, `SessionStart`, which runs when a session starts.